The right moment to start building with once-skeptical colleagues is when a concept clicks in the room and ideas start flowing. Reaching that point at Cox Communications meant explaining the extension of machine-learning models over and over, "a thousand times," with Claude helping to rewrite the story before the next conversation. This was the method described by Eric Pace, Cox's Head of AI, in a June 25, 2026 Q&A in which Anthropic asked how skeptical leaders were brought along.